It is mid-afternoon at a mobile app agency, several long coding sessions are running, and Wren has finished downloading a new proxy version. One step remains to make it live, and she is deciding whether to do it now.

Claude Code's self-hosted Agent Proxy changes version only when it restarts. On the proxy's VM, the command is:

```bash
sudo systemctl restart agent-proxy
```

Two risks affect the runners that use the proxy. A runner that starts during the restart can fail to register and exit. And if the Agent Proxy stays down longer than a runner's lease, that runner can exit and interrupt its sessions.

Wren therefore has reason to avoid starting runners during the restart and to confirm promptly that the proxy is back. Its `/readyz` endpoint should answer `200` within about 30 seconds.